A secondary school maths teacher runs a lunchtime coding club and wants a true story about a professional who started out by tinkering with school gadgets.

Boris Cherny, Head of Claude Code at Anthropic, told one when he opened the keynote at Code w/ Claude London 2026. He described the first time he felt the "magic" of coding. In secondary school he wrote programs on a TI-83 calculator that solved his math homework and tests. He also taught himself HTML so that his eBay listings for Pokémon cards would sell better. According to Anthropic's May 26, 2026 recap of the event, he learned by tinkering, and it was exciting when something ran. The teacher can retell both examples, the calculator programs and the Pokémon listings, as Cherny's own account of how he began.